# Design note: a long-running browser agent on Amazon Bedrock

**Goal.** Build an agent on Claude that checks links and forms across a product website over many turns, served from Amazon Bedrock's `bedrock-runtime` endpoint.

**API.** All requests go through InvokeModel, one of the endpoint's two APIs alongside Converse. Each of the three features below is offered through InvokeModel.

**Browser control.** The `tools` array gets an entry of type `browser_toolset_20260801`. Only select models support this toolset. Should the agent later need computer use, the entry type is `computer_toolset_20260801`, and no model change follows, because the two toolsets work on identical models.

**History management.** The agent uses compaction on demand, which is in beta, limited to supported models, and called through InvokeModel rather than Converse. The flow has two parts:

1. A request asks for a summary, and its response holds a single `compaction` content block.
2. Each subsequent request that includes this block sends the `compact-2026-09-04` beta again.

The request builder therefore attaches that beta whenever a `compaction` block is present, not just on the summary request.

**Effort changes.** Routine pages and difficult ones may warrant different effort. A message with `role: "system"` can set `output_config.effort` to adjust it mid-conversation. This per-message effort feature is also a beta, and it needs the `mid-conversation-output-config-2026-07-01` beta together with a model that supports it on `bedrock-runtime`.

**Open task.** Select a model after checking its `bedrock-runtime` availability separately for the browser use toolset, compaction on demand and per-message effort.